**Q: My script pipes `ant` output through `tr -d '"'` to clean up IDs. It feels hacky. Anything built in?**

Drop the `tr` and add `--raw-output`, or its short form `-r`. This global flag of the Claude API's `ant` CLI prints string results without their surrounding quotes, just as `jq -r` does. It pairs well with `--transform`, which picks the field using a GJSON path:

```bash
ant models retrieve --model-id claude-opus-5-6 --transform id -r
```

The ID prints bare, ready to store in a shell variable. Take care not to confuse the flag with `--format raw`, a separate option that prints the response body's raw JSON bytes.